Escalation-flagger, a skill in the commercial-legal plugin of Anthropic's claude-for-legal repository, gives Claude five instructions in order. First, load the Escalation section of the team's practice profile. Second, characterize the issue. Third, match it to the escalation matrix and name the approver. Fourth, draft the ask. Fifth, do not send it. In the skill's words: "Draft it, show it, let the lawyer send."